**Claude Academy's two-number RAG example**

Claude Academy's retrieval-augmented generation (RAG) example, in the "Building with the Claude API" course, uses an imaginary embedding model that returns two numbers: how much a text concerns medicine and how much it concerns software engineering. A query about the software engineering department normalizes (is scaled to magnitude 1.0) to [0.112, 0.993]. Its cosine similarity, where values near 1 mean a close match, is 0.983 with the software engineering chunk and 0.398 with the medical research chunk. The software engineering chunk is retrieved.